**The shape of a usage report response**

`GET /v1/organizations/analytics/usage_report`, titled Get Token Usage Over Time, is a legacy report for organizations on a Claude Enterprise plan. It needs an API key with the `read:analytics` scope and accepts an optional `anthropic-version` header. New integrations should use `GET /v1/organizations/analytics/usage` in the Usage and Cost Analytics API instead.

The response has three layers. The outermost layer holds five fields: `data`, `data_refreshed_at`, `has_more`, `next_page` and `organization_id`, the ID of the Organization.

The middle layer is the time bucket. `data` is an array of buckets ordered oldest first, one for each `bucket_width` interval (a minute, an hour or a day), with at most `limit` buckets on a page. A bucket covers the span from `starting_at`, which is inclusive, to `ending_at`, which is exclusive, both in RFC 3339 format. A quiet interval is not skipped: it appears with an empty `results` list.

The inner layer is the row. When a bucket has data and the request omits `group_by[]`, `results` holds one combined row. With `group_by[]`, it holds one row per group, up to the top 100 groups in that bucket.

A row carries two kinds of fields. The metrics are `uncached_input_tokens`, `cache_creation` (input tokens for cache creation), `cache_read_input_tokens`, `output_tokens`, `requests` and `server_tool_use.web_search_requests`, the number of web search requests made. The dimension fields label the row: `claude_tag_category`, `claude_tag_user_id`, `context_window`, `inference_geo`, `model`, `product`, `rbac_group_id`, `slack_channel_id` and `speed` (`fast` or `standard`). Each dimension field is filled in only when that dimension is listed in `group_by[]`, so all nine are null on the combined row of an ungrouped request.